**Reading `if: "repo/change_risk = low"`**

This condition, written in a rule of the Claude Approvals policy file `.claude/approvals.yml`, compares a classifier's answer with a value:

```yaml
if: "repo/change_risk = low"
```

On the left is the classifier, here a custom one called `repo/change_risk` that asks a model to rate how risky a pull request is. On the right is one of its possible answers. The condition is true when the model answered `low`. Claude Approvals is in public beta for organizations on Team and Enterprise plans.